Anthropic's sample detection rules for Security posture are five SIEM (security information and event management) rules that alert on changes in an organization's Security posture. They run over activities recorded by the Compliance API Activity Feed and assume that the SIEM already stores those activities. The rules cover accepted risks, controls attested as Failed, editors outside an allowlist, bursts of changes by one person, and attestations that end automatically. All five read one activity type, `org_security_control_attestation_updated`.